"Bound to a different conversation" is the wording of a 400 error that Claude Opus 5.6 returns by default when a request fails the prefix check. That check runs when a thinking block is sent back, and it confirms that the `system` prompt, the `tools`, and the messages ahead of the block are unchanged. Seeing the error means one of them was edited. Message Batches items are the exception: a failing item gets no error by default, and the API can drop its failing blocks.